# Decision Guide: What to Ask Claude for with Wispr Flow Connected

Wispr Flow's listing in the Claude marketplace describes five capabilities for users who connect their Wispr Flow meetings, notes and tasks to Claude. Which one fits depends on whether the need looks backward, looks ahead or concerns work still to be done.

**If there is one specific thing to remember from a past meeting,** ask it as a question. The listing calls this searching and recalling meetings: Claude locates the meeting, reads its transcript and replies.

**If the need is a digest,** ask Claude to summarize and extract. The listing names action items, decisions and open questions as the things that can be pulled, from a single recording or from a series of meetings.

**If the meeting has not happened yet,** use the calendar capability. It covers looking up upcoming meetings, resolving calendar invites and preparing beforehand.

**If something has to be done after a meeting,** ask Claude to capture or track a task. Action items can be created, updated and searched, which the listing presents as the way to keep follow-ups from slipping. Four tools, meaning named operations that the integration exposes to Claude, handle tasks: `add_task`, `update_task`, `search_tasks` and `get_task`.

**If the detail was written down in a note,** ask Claude to work across notes. Scratchpad notes in Wispr Flow can be searched and referenced together with the meeting history.